**Q: A while back I added a few plugins from the claude-plugins-community marketplace on GitHub, and now I see it has a deprecation notice. I assume the ones I already have will keep working and I can leave them alone?**

That assumption is not safe. The deprecation warning in the anthropics/claude-plugins-community README says that plugins you installed from this marketplace may stop loading, and it asks you to install them again from claude.ai/plugins. That address is also where the README now sends anyone looking for plugins. The repository itself will be archived and then deleted, so reinstalling your plugins from claude.ai/plugins is the step that the README asks existing users to take.